Every Monday, Tomás opens the file where his collector saves activity from Claude Desktop on third-party (3P), and last week's entries are gone. The server reboots on Sundays, so he has been copying the file aside by hand each Friday.

His OpenTelemetry Collector's file exporter lacks a `rotation` block. Without rotation, the collector empties the file each time it starts. Adding the block replaces his Friday copy:

```yaml
exporters:
  file/claude:
    path: /var/log/claude-otlp/logs.jsonl
    rotation:
      max_megabytes: 100
      max_backups: 0
      max_days: <days>
```

`max_megabytes` starts a new file at that size, here 100. `max_backups: 0` puts no limit on the number of earlier files. `max_days` deletes earlier files after that many days, so Tomás replaces `<days>` with a period long enough for his usage analysis. He then restarts the collector.